**Decision Guide: Write It in the Protocol, Move It Elsewhere, or Mark It Not Applicable**

Writers who use the NIH/FDA protocol template in Anthropic's clinical-trial-protocol skill face several choices about where content belongs. This guide covers four of them, drawn from the parts on unanticipated problems (UPs) and statistics.

**If the content is operational detail about UP reporting,** place it in a MOP (manual of procedures) or SOP (standard operating procedure). The template expects that document to include a description and flow chart showing when events are reported to regulatory groups and to oversight groups, for example a DSMB (data and safety monitoring board), a safety monitoring committee, or an independent safety monitor. The same document identifies the study staff responsible for completing and signing off on UP report forms.

**If participants will be informed about UPs,** describe how in Section 8.4.3, on an individual or aggregate level. Otherwise, keep the heading and note it as not applicable.

**If the content is a statistical test or analysis plan,** put it in the subsections of Section 9, "Statistical Considerations", and leave the chapter heading itself empty. Those subsections should show how the study will answer its most important questions precisely and with minimal bias while staying feasible. For many elements, the template points to the ICH E9 guidance "Statistical Principles for Clinical Trials" and to the CONSORT statement, which describes standards for improving the reporting quality of randomized controlled trials.

**If a separate Statistical Analysis Plan (SAP) will be developed,** the Section 9 subsections can be summarized. The SAP generally takes the additional detail, such as analysis populations and a summary of statistical strategies, and should be completed before database lock and unblinding of the study data. Either way, the protocol states whether a formal SAP will exist.